**Is there a flag or special session type for WAG? My `wag` credential is saved and the MCP provider has accepted our issuer.**

There's no flag to set. In Claude Managed Agents, a workload authorization grant (WAG) lets an agent call an OAuth-protected MCP server under its own identity; the feature is in beta and available by request. Once the `wag` credential is in a vault and your issuer URL is registered with the MCP server's authorization server, you start a session and reference that vault at creation, the same way you would reference any other vault. The first time a call needs an access token, Anthropic requests one. A session is also how you test the setup, because creating the credential never contacts the server: send a message that requires one of the server's tools.